**From external OIDC identity to a workspace-scoped token**

For an external OIDC identity to receive an OAuth access token from Anthropic through workload identity federation, an authorization rule checks match conditions and mints the token for its resolved target. Each token covers one workspace, drawn from those where the rule is enabled; if there are several, the caller picks one during the exchange. In the Claude API, the object representing this rule is `FederationRule`, whose `type` is `federation_rule`.